On Monday morning, staff at a logistics firm can't sign in to Claude Desktop after an update, although sign-in worked the week before. Samir, the endpoint administrator, hasn't edited any policy. Months ago, however, he entered a malformed value in the policy that says which organization users must belong to.

The update exposed that old mistake. Claude Desktop v1.49585.0 (2026-09-08) changed how the app handles an invalid "Required organization" device-policy value. Earlier versions ignored such a value. From that release, an invalid value blocked sign-in with a configuration error, which is shown in the diagnostic report. Samir should look for the configuration error in the diagnostic report of an affected device and then correct the "Required organization" value in the device policy.